**Checking why Claude Desktop shows no HIPAA status**

A wrong account or organization is the first thing to rule out: in the account menu, the member should be using their work account with the Claude Enterprise organization selected. Next comes the possibility that the HIPAA configuration hasn't been applied, which the Primary Owner checks under **Organization settings > Data and privacy**. Both checks follow a restart of Claude Desktop and a look at the account menu, the sole location of the indicator for members with unified Claude. That indicator is the **HIPAA configured** label.